Priya leads a four-person team building a booking app. She wants her issue tracker connected to Claude Code everywhere she works, a staging database connected for the whole team, and a half-finished test server connected only for herself. She wonders whether one setup can cover all three.

Claude Code handles this with MCP installation scopes. An MCP (Model Context Protocol) server gives Claude Code access to an external tool, and its scope decides which projects it loads in and whether teammates receive the configuration.

| Scope | Loads in | Shared with team |
| - | - | - |
| Local | Current project only | No |
| Project | Current project only | Yes, via version control |
| User | All your projects | No |

Priya's tracker fits user scope, the database fits project scope, and the test server fits local scope. Separately, administrators can deploy or provide servers for every user through managed configuration.